# Questions and answers: rotating the CA when you bring your own tunnel certificate

These answers apply to a Claude Enterprise MCP tunnel deployed with a server certificate that you supplied: `serverCertSecret` in the Helm values, a Docker Compose install whose `setup` service uses neither `--register-ca` nor `--ca-dir`, or any `kubectl apply` or Kustomize install. The certificate authority (CA) is the one that signed that certificate.

**What is the sequence?**
Preparation comes first: a terminal with OpenSSL 3, access to each install, an Owner, and room under the tunnel's limit of two CAs. Seven steps follow. Record the old CA's fingerprint, create the new CA, add it to the tunnel, deploy a certificate from it, stop serving the old certificate, test the tunnel, and revoke the old CA.

**What kind of CA do I create?**
Make a self-signed root CA in your own certificate system, and confirm that it meets all of the tunnel's CA certificate requirements. Dedicate it to the tunnel. Save its certificate under the name `ca.crt`, in a new directory.

**Can I deploy the new server certificate before the tunnel knows its CA?**
No. An Owner adds the new CA to the tunnel with you first. Then you renew the server certificate from that CA on every install, checking it against the new `ca.crt`.

**On Docker Compose, how do I know that a host has dropped the old certificate?**
One of two things must be true for each host. Either this command shows `TLS certificate reloaded` with a time later than your copy of the new files:

```bash
docker compose logs --since 1h mcp-proxy
```

or you created that host's containers again after the copy. Don't move on to the test while any host meets neither condition.